**Comparing the Tool Groups of the Ramp Data MCP**

The Ramp Data MCP is the integration through which Claude users access Ramp Data, a plugin in the Claude marketplace. It provides nine tools, which split six to three between the two parts of Ramp Data. Ramp Rate, the part on vendor adoption, pricing, and switching trends, has six tools prefixed `ramp_rate_`. The AI Index, the part on how businesses are spending on AI, has three tools prefixed `ai_index_`.

Judged by their names, the six Ramp Rate tools divide evenly into a category group and a vendor group, which gives three groups of three.

| Group | Part of Ramp Data | Tools |
|---|---|---|
| Category | Ramp Rate | `ramp_rate_list_categories`, `ramp_rate_get_category_summary`, `ramp_rate_get_category_vendors` |
| Vendor | Ramp Rate | `ramp_rate_resolve_vendor`, `ramp_rate_get_vendor_profile`, `ramp_rate_compare_vendors` |
| Adoption | AI Index | `ai_index_get_adoption`, `ai_index_get_adoption_by_sector`, `ai_index_get_adoption_by_size` |

The groups differ in how their names are built. Every AI Index tool contains `get_adoption`, and two of the three add a suffix, `_by_sector` or `_by_size`. Among the category tools, one uses the verb `list` and two use `get`. Each vendor tool has its own verb: `resolve`, `get`, or `compare`.

One name mentions both categories and vendors. The tool `ramp_rate_get_category_vendors` sits with the category tools, though it ends in `vendors`, as `ramp_rate_compare_vendors` does.